Before adding a 60-page parts manual to the system prompt, the developer of a bicycle-repair help desk wants to know how many tokens it will cost. His workaround so far has been to send the file to a Claude model as a real request and read the token total afterward, which runs the model just to measure the file.

The Claude API has a tool for exactly this job. `count_tokens` returns the token count of a prompt or file without running inference, so no answer is generated. He can measure the manual, the existing system prompt and a sample question, then use those counts in his cost estimate. The counts still need rates to become dollars, and those rates should come from Anthropic's Pricing page, fetched at the time, never from memory.